Whenever the camera settings change, a chess-scanning app's build should confirm that sample board photos reach Claude at full size, without running inference. The Claude API's Token counting endpoint can make that check, because it honors the `transformations` field on image blocks. Include each sample embedded and marked:

```json
{
  "type": "image",
  "source": { "type": "base64", "media_type": "image/png", "data": "..." },
  "transformations": { "oversized_image": "error" }
}
```

`"error"` means that an image needing a resize is refused, and counting rejects an embedded image exactly as the Messages API would. The check covers embedded images only. Counting rejects images supplied by URL or file ID instead of fetching them, so a marked image from those sources is checked only at Messages time. A successful count also doesn't prove that the photo is within the Messages API's request limits.